**When the cluster's API endpoint isn't on port 443**

The sandbox-side settings of the self-hosted Claude Managed Agents egress gateway (`cma-egress`, the sandboxes' proxy to the internet) describe where the Kubernetes API endpoint is. If that endpoint uses port 443, listing its addresses in `egress.gateway.apiServerCIDRs` needs no accompanying port setting. For any other port, add `egress.gateway.apiServerPort` to `cma-values.yaml` as well, unless network policy is enforced by Amazon VPC CNI, where it stays `443`. Both the addresses and the port appear in the output of `kubectl get endpoints kubernetes -n default`.